**Q: I'm filling in the JWT settings for my first C# MCP server and got stuck on "audience". What value goes there, and what else do people set alongside it?**

The audience identifies who a token was issued for. In the MCP authorization guide's C# server (.NET 10, ASP.NET Core JWT bearer authentication), it is the URL that clients connect to, and a trailing slash is not ignored in the comparison. Inside `AddJwtBearer`:

```csharp
var mcpServerUrl = "http://localhost:3000/mcp";

options.BackchannelTimeout = TimeSpan.FromSeconds(5);
options.MapInboundClaims = false;
options.TokenValidationParameters = new TokenValidationParameters
{
    ValidAudience = mcpServerUrl,
    IgnoreTrailingSlashWhenValidatingAudience = false,
    NameClaimType = "sub",
    ValidAlgorithms = [SecurityAlgorithms.RsaSha256],
};
```

Besides the audience, these lines limit valid algorithms to `RsaSha256`, use the `sub` claim as the name, turn off inbound claim mapping, and set a 5-second backchannel timeout.